A request to the Claude API that includes 20k+ tokens of documents or data raises a question of order. Performance is better when the bulky material comes first and the query, instructions and examples follow beneath it. The gain holds across all Claude models, Claude Haiku 4.5 and the Claude 4.6 and later models among them. This arrangement is part of long context prompting, under the rule to put long-form data at the top.